`proposal-builder` and `grant-rfp-writer`, two skills in Anthropic's Small Business plugin, share one requirement for their connected path: Google Drive or Microsoft 365. Their optional connectors differ. `proposal-builder` can use Apollo, Atlassian, Canva, DocuSign, Notion, Trello and Zoom, plus a ledger or a payments connector for pricing history and the deposit invoice. With no connectors it takes uploads in and produces DOCX or PDF output. `grant-rfp-writer` can use DocuSign, Calendar and Trello, and its zero-connector fallback is document upload plus web search.